**Q: My hooks feed context to Claude. Is that text kept word for word when Claude Code compacts, and if not, how do I get it back in?**

It is not carried over as a separate item. Context that hooks added earlier in the session, such as output from a PostToolUse hook after an edit, is summarized with the rest of the conversation during compaction.

To put hook output into the compacted context, use a SessionStart hook that matches the `compact` source. Claude Code runs SessionStart hooks with that match and adds their output to the compacted context. That gives you a way to supply information again after compaction instead of depending on what the summary retains.